Teams on monday.com that want a custom agent anyone can assign work to can create one with prompts, selecting Claude as its model if they choose. Once built, the agent receives a name, a face, and a spot on the board from the platform. The capability that does this, as described by claude.com in August 2026, is called monday Agents.